**Describing a captured Zoom PCM file to FFmpeg**

To play or convert raw PCM (uncompressed) audio recorded through the Zoom Video SDK on Windows, a developer tells FFmpeg or FFplay three things: the sample format, the sample rate and the channel count. The raw audio capture guide in the Zoom plugin, found in Anthropic's knowledge-work-plugins repository, gives a flag for each. Signed 16-bit little-endian samples are written as `-f s16le`, a rate of 32000 Hz as `-ar 32000`, and mono as `-ac 1`. Stereo audio uses `-ac 2` instead.

```cmd
ffmpeg -f s16le -ar 32000 -ac 1 -i audio.pcm output.wav
```